For a prototype that people can click through, or a design that should carry a brand's own colors and type, a dedicated kind of artifact exists in Claude. It sits among the named kinds for common work, alongside those for documents and presentations, so this job does not call for a custom artifact built from scratch. The kind to ask for is Claude Design.